**`allowedWorkspaceFolders` and resumed SSH sessions**

`allowedWorkspaceFolders` is a Claude Desktop configuration key that lists the folders users may work in. With `/resume` for Claude Code sessions saved on a Linux or macOS SSH host (Amazon Bedrock, Claude Desktop 6.28899.6 or later), the list applies to the folder that the user picks. It doesn't bind a terminal session on the host. A saved conversation can therefore hold file contents from elsewhere on the host, and those contents reach the device when Claude Desktop copies the conversation.